**What Anthropic's guide "Building effective AI agents" covers and concludes**

Anthropic's guide "Building effective AI agents" surveys a range of ways to implement AI agents. At one end are single-agent systems, in which one agent handles a focused task. At the other are multi-agent architectures, in which several agents take on complex challenges that span multiple domains. Along the way the guide presents real-world use cases from across industries, examines architectural patterns together with their trade-offs, and sets out frameworks for making informed implementation decisions.

Chapter 04, titled "Looking forward: the future of building AI agents", closes the guide and states Anthropic's central conclusion. Successful implementation, in Anthropic's view, means aligning technical complexity with business value. The goal is not to chase the most sophisticated architecture that a team is capable of building.

The guide also marks the limits of its own advice. It calls its frameworks and patterns a solid foundation, but it says that the specific implementation at any organization will depend on three things:

- the organization's risk tolerance
- its resource constraints
- how ready it is for autonomous systems

Two companies that read the same chapters on patterns and trade-offs may therefore end up with different designs. The guide supplies the shared groundwork, and those three local conditions determine what each organization builds on top of it.